**Which credential wins when Claude Code finds several**

A machine can hold more than one valid credential, yet Claude Code uses just one. Cloud provider credentials come first, then the `ANTHROPIC_AUTH_TOKEN` variable, then `ANTHROPIC_API_KEY`. After those, Claude Code looks to `apiKeyHelper` output, `CLAUDE_CODE_OAUTH_TOKEN`, Anthropic profile and federation credentials, and finally the subscription OAuth credentials from `/login`. A company-account sign-in to an organization's LLM gateway takes the place of everything below cloud provider credentials, and a Claude apps gateway token overrides the whole ranking. This ranking is Claude Code's authentication precedence.